# Short-answer quiz: getting the EFS setup file for Amazon S3

Background: Enterprise Frontier Safeguards (EFS) is a Claude Platform beta. With its customer-owned storage, a workspace's Sealed Safety Data goes to a bucket in your cloud account. A setup file creates the AWS resources.

**1. You registered your S3 bucket through the Admin API. Where does the setup file come from?**
From the Claude Console, which fills in your values. An Organization Admin opens the Data retention page, selects **Organization** at the top, clicks **Finish setup** beside the registered bucket, and stops at **Create in AWS**.

**2. After that, must you run the file?**
No. Creating the same resources another way is allowed, provided they match the file.

**3. In the Connect storage dialog, when does the file appear, and for how long?**
It appears at **Create in AWS**, once you've entered your bucket's details. Save the file and its commands then, because the Console no longer shows them after **Test setup** passes.

**4. You entered `eu-west-1` in the dialog, and the file's header names a different region. Which one do you use?**
`eu-west-1`. Everything is created in the region entered in the dialog.

**5. A colleague offers an older setup file for your new bucket. Do you run it?**
No. For a new bucket, run only the file that the dialog gives you, which creates seven IAM roles.

**6. An earlier file that creates roles with fixed names has already been run. Where do you look?**
In troubleshooting for customer-owned storage, at the entry "Test setup says that Anthropic could not assume the verify role".